**Decision guide: when pitch deck data and template do not line up**

The pitch-deck skill in Anthropic's Pitch Agent plugin (repository anthropics/financial-services) includes a Content Mapping Reference whose workflow runs in four steps: inventory the source data, match it to template sections, identify gaps, and resolve the gaps before populating the template. The decisions below arise in the last two steps and depend on the first two.

**What has to exist first**

The inventory is a list of all available data: market size figures and ranges, growth rates (CAGR, or compound annual growth rate, and YoY, or year over year), company names and descriptions, segment definitions, financial metrics, source citations and dates, and footnote content. Each part of the template is then entered in a matching table:

| Template Section | Required Data | Source Location |
|---|---|---|
| [Section name] | [Data needed] | [Where to find it] |

**Which gap is it, and what follows?**

- *The template requires data that the sources lack.* This is missing data. Flag it for the user or search for additional sources.
- *The sources contain data with no home in the template.* This is extra data. Confirm whether it should be excluded or whether the template needs adjustment.
- *The data exists but in the wrong format.* This is a format mismatch. Transform the data to the required format.

**Is this area meant for content at all?**

Mapped data belongs in output areas. Templates often also include guidance: text in [brackets] shows what to replace, and example content shows the expected format. An instruction box, a colored box that often has a yellow background and white text, says what to do and should be reformatted or removed in the final deck.